A map of how a service fits together, drawn from the real import graph instead of a whiteboard, is Anthropic's suggestion for staff engineers and architects. For designers and frontend engineers it suggests multiple UX directions for one screen, made from real components so that the one picked can ship. For software engineers it suggests a walkthrough of a pull request or bug that reviewers can follow, taken from the diff and surrounding code. All three were proposed on June 18, 2026 as artifacts, the live web pages that Claude Code builds.